# Review comments on a draft Claude Tag admin runbook

The draft below covers Claude Tag in a company that uses Slack Enterprise Grid. Each quoted line needs a correction.

> Have the Grid org admin send `@Claude connect` and copy the one pairing code from the reply.

On Enterprise Grid, a Grid org admin's reply contains two codes. The workspace code starts with `workspace_`, and the Grid-wide code starts with `enterprise_`. Name both prefixes so that readers can tell them apart.

> Anyone with the Claude Tag Admin permission can change every Claude Tag setting.

That overstates the permission. Some settings need an Owner of the Claude organization even when a role includes **Claude Tag Admin**, and **Channels Claude can search** is one of them.

> If you see "You don't have permission to change this setting. Your previous setting is unchanged.", try the channel's Configure page instead.

The message can appear in both places, at `claude.ai/admin-settings/claude-tag` and on the **Admin** tab of a channel's Configure page. It means the person's role lets them open the settings without including permission to change that one. Replace the step with "Ask an Owner of the Claude organization to make the change."

> Whenever Claude doesn't reply, review the workspace settings.

Split this by scope. Silence across a whole workspace or channel usually traces back to the app's authorization or configuration. If Claude is silent in a single thread and responds everywhere else, no setting is responsible: the thread is muted or its session is stuck.